**An 8 MB base64 image works on the Claude API and fails on one of our cloud deployments. Which platform is the likely culprit?**

Look at Amazon Bedrock, where each base64-encoded image is limited to 5 MB. The Claude API and Claude Models on Google Cloud (Google managed) both allow up to 10 MB per base64-encoded image, so 8 MB is within their per-image limit.

Pixel dimensions are checked separately from size in megabytes. An image can measure at most 8000x8000 px, and a request with more than 20 images puts all of them under a stricter dimension limit. Keeping both sides at 3,000 px or less stays within that stricter limit on all platforms.